**Q: The URL for acknowledging work has the environment ID first, so I'm passing `environmentID` as the first argument to `client.beta.environments.work.ack`. That's how the Anthropic TypeScript SDK wants it, right?**

No, the positional argument is the work ID. Although the path contains both IDs, these four beta methods are called as `(workID, { ...params })`:

```ts
client.beta.environments.work.retrieve(workID, { ...params })
client.beta.environments.work.update(workID, { ...params })
client.beta.environments.work.ack(workID, { ...params })
client.beta.environments.work.stop(workID, { ...params })
```

`retrieve` sends GET /v1/environments/{environment_id}/work/{work_id}, and `update` sends a POST to that same path. The `ack` method sends POST /v1/environments/{environment_id}/work/{work_id}/ack, and `stop` sends POST /v1/environments/{environment_id}/work/{work_id}/stop. Every one of the four returns a `BetaSelfHostedWork`. The environment ID does come first for `list`, `poll` and `stats` in the same namespace.